**My tunnel client log says `at capacity` after a token replacement. Good enough?**

*Docker Compose, Claude Enterprise MCP tunnel. The new connect token is in `data/connect-token`.*

No, that log fails the check. After storing the token, recreate the tunnel client from the deployment directory and read its log:

```bash
docker compose up -d --force-recreate --no-deps tunnel-client
docker compose logs tunnel-client
```

Passing takes two things together: `relay authenticated` is present, and there is no `at capacity` line. If `relay authenticated` is missing or `at capacity` shows up, as in your case, look up the cause among the tunnel client errors before treating the replacement as complete.